**One of my modules says `changed since verified` in the code-modernization progress pane, another says `not verified yet`, and the pane isn't pointing me to the next module. What's going on?**

Both labels in the live progress pane of Claude Code's code-modernization plugin mark a module that needs a check. `not verified yet` means the module is built and nothing has checked it. `changed since verified` means its notes or test reports changed after its check. For a module in either state, the pane shows the verify command as the next step, before the next module is started:

```
/code-modernization:modernize-verify
```